**Worked example: self-employment tax on USD 80,000 of profit**

This example follows the calculation assumptions of tax-season-organizer, a skill in Anthropic's Small Business plugin. All figures are for the 2025 tax year and must be checked against the year an owner is asking about.

Self-employment (SE) tax, according to the skill, applies to sole proprietors, single-member LLCs and partners. It is computed in three steps.

1. Multiply net profit by 92.35% to get the SE tax base. The 7.65% reduction accounts for the employer-equivalent deduction.
2. Multiply the base by 15.3%, which is 12.4% for Social Security plus 2.9% for Medicare. The Social Security portion applies only up to the wage base, USD 176,100 for 2025.
3. Divide the SE tax by two. That half is deductible and reduces taxable income.

The skill illustrates the steps with a net profit of USD 80,000:

```
Net profit:      USD 80,000
SE tax base:     USD 80,000 × 92.35% = USD 73,880
SE tax:          USD 73,880 × 15.3%  = USD 11,304
Deductible half: USD 11,304 ÷ 2      = USD 5,652
```

The deductible half carries over into the federal income tax estimate through a figure called adjusted net income:

```
Adjusted net = net profit − (SE tax ÷ 2) − QBI deduction (if applicable)
```

In this example, the middle term is the USD 5,652 computed above. The last term, the qualified business income (QBI) deduction, can reach up to 20% of qualified business income and is significant for many small businesses. The skill nonetheless keeps it out of the base estimate. Claude is told to note that it is not included and that the accountant should apply it.